**Q: I turned on `ops` in the freeform breakout and wrote a `services.json`. Is that the only file it uses?**

It is one of three. In the freeform breakout of Anthropic's Agent SDK workshop (anthropics/agent-sdk-workshop), the `ops` tool category uses `services.json`, `alerts.json` and `runbooks.json`, all dropped into `02-breakouts/freeform/data`. Each is a JSON array. Entries in `services.json` have `name`, `status`, `dependencies`, `current_alerts` and `last_deploy`. Those in `alerts.json` have `fired_at`, `service`, `severity` and `message`. A runbook in `runbooks.json` has `id`, `title`, `summary` and `steps`. Because the freeform data directory is intentionally empty at the start, none of the three exists until you add it.